**Does each of our Claude organizations need to verify our email domain separately?**

No. Under centralized management, in beta on Enterprise plans, verified email domains belong to the parent organization, the level that represents your whole company. They are held on the Domains page of the parent console at admin.claude.com, and every child organization (each individual Claude organization under the parent) shares them.

A verified domain can belong to only one parent organization. Each domain signs in through the identity provider you choose for it, or through several if you use split domains, the feature that routes one domain to more than one provider. Verification alone doesn't give users single sign-on: a domain with no identity provider has no SSO sign-in.